**I named a metric "Factual accuracy (0-1, judge-scored)" and the legend chops it off with "...". Where should the long description live?**

Put it in `metrics.md`, which is the place for qualifiers, units and definitions. In the `/claude-api build-eval` setup for Claude apps, metric ids and their labels are declared under `metrics` in `.claude/hillclimb/<flow>/_state.json`, and that declaration tells the report which columns to draw.

The full viewer's legend has limited width and truncates long text with an ellipsis, so keep each `label` to 14 characters or fewer. "Accuracy" fits, and the note about the scale and the judge moves to `metrics.md`. Make sure the runner then populates each declared id in every case's `grade`.